**Q: Our test suite prints thousands of lines. What should I do with that before handing it back to Claude as bash tool output?**

Shorten it in your application to avoid token limit issues. With the bash tool (`bash_20250124`), you return command output in a `tool_result` block. The Claude API doesn't truncate tool results, and it rejects an oversized request. This Python helper keeps the first 100 lines by default:

```python
def truncate_output(output, max_lines=100):
    lines = output.split("\n")
    if len(lines) > max_lines:
        truncated = "\n".join(lines[:max_lines])
        return f"{truncated}\n\n... Output truncated ({len(lines)} total lines) ..."
    return output
```

Output at or under the limit passes through unchanged. Longer output is cut and ends with a note giving the total line count, which tells Claude that it is seeing only part of the result.